New to a nonprofit's communications team, a project assistant knows colleagues, teams and campaigns only by what people call them in meetings. He wonders whether Claude can look these up in Adobe Workfront from a name alone. The Adobe Workfront plugin in the Claude marketplace lists six lookup tools covering users, teams, projects and region:

```
approvals_get_current_user
approvals_find_user_by_name
approvals_find_team_by_name
approvals_find_project_by_name
approvals_get_projects_by_owner
approvals_get_adobe_region
```

Three of them end in `by_name`, one each for a user, a team and a project, which suits his situation. The remaining three are named for getting the current user, the projects belonging to an owner and the Adobe region. All six share the `approvals_` prefix.